**Server tools, the MCP connector and programmatic tool calling in an async loop**

Server tools, the MCP connector and programmatic tool calling each bring cases that an async tool loop on the Claude Messages API has to handle. Async tools let an application answer a slow call with a `"running"` result and send the outcome later. The basic reference Python loop has no code for these three features. Its `tools` list has a custom `run_tests` tool and the wait tool only, so add the handling when your requests include any of them.